# Decision Guide: Gateway Settings from Claude Code 2.1.277 and 2.1.278

These questions help an operator choose among the gateway-related options that two Claude Code releases introduced.

**Is a forward proxy the only egress of your Claude apps gateway?**
If so, version 2.1.277 added a variable for that case:

```bash
CLAUDE_GATEWAY_PROXY_IS_EGRESS_BOUNDARY=1
```

With it set, every outbound request passes the hostname to the proxy rather than resolving it locally.

**Do you run a proxy in front of a provider, and does it need fixed headers?**
Upstreams on a Claude apps gateway accept a `headers:` map as of 2.1.277. The map is optional, and it sends static headers to that proxy.

**Do your users work in auto mode?**
Version 2.1.278 made the server-side classifier the default for auto mode on gateways, and likewise on Bedrock, Vertex and Foundry and for Claude API and Enterprise users. Keeping the default means no charge for classifier overhead. When a billed fallback occurs, Claude Code gives a warning. Billing is covered at https://code.claude.com/docs/en/auto-mode-classifier-billing.

**Do you want to leave the server-side default?**
Set the following, which opts out on Bedrock, Vertex, Foundry and gateways:

```bash
CLAUDE_CODE_AUTO_MODE_SERVER=0
```

**Are you unsure where a given session's classifier runs?**
Run `/status` and read the `Auto mode server` row, added in 2.1.278. It reports whether that session's auto mode classifier runs on the server.